Strategic guidance from a more intelligent model does not require running a whole request on that model. The Claude API can run a quicker, cheaper model, called the executor, and let it receive direction from a higher-intelligence model, called the advisor, in the middle of generation. A request might, for instance, run on `claude-haiku-4-5` and get guidance from `claude-opus-4-8`, which is a valid pairing. The feature that sets this up is the advisor tool, a server-side tool in beta whose type is `advisor_20260301`.